**Q: I've looked at plenty of travel integrations that only search. Does AUTONOMAD's Claude plugin expose anything past that, like booking or cancellation tools?**

It does. Apart from its five search tools, the AUTONOMAD plugin in the Claude marketplace lists seven more. Four have booking in their names: `create_booking_intent`, `preview_booking_change`, `request_booking_change` and `cancel_booking`. The remaining three are `get_updates`, `get_capabilities` and `message_autonomad`. Keep one condition in mind when reading that list: AUTONOMAD's listing says that asking Claude to rebook or cancel a trip is something you can do once you add its Trip Concierge.